Only these hosts, or never these hosts: each web tool in Claude Managed Agents gets one of those two rules, not both. The limit is per entry, and search and fetch have an entry each, so search can be confined to a short list while fetch merely avoids a host. "Only these" is spelled `allowed_domains` and "never these" is spelled `blocked_domains`, as in these two `configs` entries:

```json
[
  { "type": "web_search", "name": "web_search", "enabled": true, "allowed_domains": ["docs.example.com"] },
  { "type": "web_fetch", "name": "web_fetch", "enabled": true, "blocked_domains": ["ads.example.com"] }
]
```